**Turning down a teammate's agent proxy credential**

If an organization owner declines a credential sent in through a Claude Code agent proxy provisioning link, three things happen: the link is revoked, the credential is deleted, and the disabled rule created for it is deleted too. The Compliance API entry for this decision names the owner as `actor` and keeps the original submitter's tagged account ID, such as `"user_01HX..."`, in `submitted_by_user_id`. The affected objects are identified by `rule_id`, `profile_id`, `link_id` and `credential_id`. In `GET /v1/compliance/activities`, the entry's type is `ccr_agent_proxy_provisioning_credential_rejected`.